**When Agent Proxy enforces a Claude Tag domain block**

Agent Proxy blocks or forwards the requests it receives according to Claude Tag's domain settings. When a block and an allow for one domain both apply to a Slack channel, their scopes (channel, workspace, or **Slack**) decide the result. Agent Proxy blocks the requests the block covers in three cases: a domain entry or connector allows the domain at the same scope as the block, the block is at a narrower scope than the allow, or only the environment's network access setting allows the domain. In an Anthropic-hosted environment, a block doesn't apply to pages Claude opens with its built-in fetch tool.